**Q: I've spent a couple of weeks getting Claude Code tuned for our project, and now three new people are joining. What's the least painful way to give them the same configuration I have?**

Put it in version control. Check `.claude/` into the repository, covering your CLAUDE.md (the project instructions that Claude Code loads each session), your commands, and your MCP config (the connections to external tools). Once that's committed, anyone who clones the repo gets the same Claude Code setup automatically.

There's a second route for skills, the reusable prompts that you invoke as slash commands. Skills can be packaged as a plugin, and teams then install that plugin from within Claude Code using the `/plugin` command.